**Something to show the auction house on Friday**

An auction house catalogues lots in desktop software, and a contractor has a few days to show Claude filling in lot descriptions by mouse and keyboard. He has no virtual desktop, no action code and no loop, and he would rather not write them all before the first demonstration.

Anthropic publishes a reference implementation for the computer use tool, the Claude API feature that gives Claude screenshots plus mouse and keyboard control. It lives at `github.com/anthropics/claude-quickstarts/tree/main/computer-use-demo` and includes all of the components needed to have Claude use a computer. Its purpose is to help developers get started, which matches the contractor's week.

The demo is not the only route. If the auction house later needs something shaped around its own software, he can build a custom computer use environment that suits those needs.